# Troubleshooting failures and dropped connections: Claude Agent SDK for TypeScript

**My retry logic stopped catching 529 responses.** Version 0.3.150 changed the `api_retry` system message to report `error: 'overloaded'` for a 529 and reserved `'rate_limit'` for a 429. A check of `error === 'rate_limit'` needs to match `'overloaded'` too, or can switch to `error_status === 529`.

**A bad model name no longer produces `'invalid_request'`.** Starting with 0.3.144, assistant messages and `StopFailure` hooks reported `error: 'model_not_found'` when the selected model does not exist or is not available.

**A headless `--sdk-url` session exited non-zero.** Read stderr. Version 0.3.142 added this exit, with a diagnostic, for a remote transport that closes permanently through a 401, 403, 404 or a permanent WebSocket close. Earlier versions exited 0 without saying anything.

**A second `initialize` fails with `Already initialized`.** That error predates 0.3.161, which made the `initialize` control request idempotent: repeating it returns the same success payload. `ControlResponse` also gained the optional field `pending_permission_requests`, mirroring `ControlErrorResponse`.

**A `mirror_error` message arrived.** A `SessionStore` mirrors session transcripts to external storage through the `sessionStore` option, introduced as alpha in 0.2.113. Version 0.2.119 made the SDK retry a failed `SessionStore.append()` up to 3 times with short backoff. On that version or later, `mirror_error` is emitted once those retries are used up and the batch has been dropped.

**An MCP server proxied through claude.ai went away during a long session.** Check the version. Release 0.2.119 made long-running SDK sessions reconnect claude.ai-proxied MCP (Model Context Protocol) servers after a transport-stream abort.